Ingrid is writing a parser for an internal admin panel at an architecture firm. It should show the agent memory held on Amazon Bedrock, and she needs two answers: where the records sit in the reply, and how to tell when the last batch has arrived.

The reply comes from List Memory Stores (Amazon Bedrock), the beta Claude API endpoint `GET /anthropic/v1/memory_stores`. It has two top-level fields. `data` is an array of `BetaManagedAgentsBedrockMemoryStoreListItem` objects, one for each memory store (a named Managed Agents resource that attaches to a session). `next_page` is an opaque cursor that starts with `page_`, or `null` when there are no more results.

```json
{
  "data": [],
  "next_page": null
}
```

Her loop stops when `next_page` is `null`. Otherwise it passes the string on unchanged as the `page` query parameter, together with any filters, because the cursor doesn't carry them.